"Conflict over `.spec.replicas`" is where the evening's maintenance halted for a developer of a community-garden scheduling app. He was installing the egress gateway for self-hosted Claude Managed Agents on Kubernetes. Earlier in the procedure, he had scaled `cma-dispatcher` to zero replicas to remove the sandboxes of earlier sessions. The upgrade that switches sandboxes to `gateway` egress mode is meant to start the dispatcher again, but this conflict can stop it.

The remedy is to set the dispatcher to one replica by hand and repeat the same upgrade:

```bash
kubectl -n cma scale deployment cma-dispatcher --replicas=1
helm upgrade cma kubernetes/chart --namespace cma -f cma-values.yaml --wait
```

If a tool such as Argo CD manages the deployment, its automated sync should stay off until everything runs again and the tool's source matches what was deployed.